`--profile` tells `ant profile get` and `ant profile set` which profile to act on in the Claude Platform `ant` CLI. Its value is the profile's name, the label under which a sign-in was stored.

```bash
ant profile get --profile other-ws
ant profile set workspace_id wrkspc_01... --profile other-ws
```

Both lines target `other-ws`. A command that names no profile uses the active profile, which is `default` until another one is made active.